Keeping the chain from problem to solution short is the stated aim when a knowledge base article about a known bug or limitation links to its workaround. A related practice sends readers of a brief FAQ answer onward to a detailed article, with the line "For a full walkthrough, see [Guide to X]". Both recommendations appear in /kb-article, a skill in the customer-support plugin of Anthropic's knowledge-work-plugins GitHub repository.